Virtual devices in the Zoom Video SDK for Linux are interfaces for handling custom media. The partner-built Zoom plugin's architecture guide lists four: `IZoomVideoSDKVirtualAudioMic` sends custom audio, `IZoomVideoSDKVirtualAudioSpeaker` receives audio in headless setups, `IZoomVideoSDKVideoSource` sends custom video, and `IZoomVideoSDKShareSource` sends custom share content. Each must be set before joining the session.

```cpp
session_context.virtualAudioMic = new VirtualMic();
session_context.externalVideoSource = new VirtualVideo();
video_sdk_obj->joinSession(session_context);
```